Reusing a key name in `az keyvault key create` adds a new version to the existing Azure Key Vault key. That matters when the existing key is an RSA key already in service for Claude's customer-managed encryption keys (CMEK): running the command with its name and `--kty oct-HSM` would give it an AES version, which you should not do. Moving a key that is already in use for CMEK from RSA to AES isn't currently supported.